# Worked example: closing findings by severity in Claude Approvals

A team using Claude Approvals wants leads to close serious findings and any person with write access to close the rest. Findings are review threads that a classifier reports, and the `findings` key in `.claude/approvals.yml` controls who may close them.

The `resolution` key under `findings` accepts four kinds of value. A plain people list such as `humans` applies to every classifier and admits authors, so it can't separate serious findings from others. A map gives each classifier name its own list, which divides by classifier and not by severity. The value `nobody` keeps a finding open after a person's resolve alone, though a classifier can close its own. The fourth kind, a list of `{ if, from }` sets, fits:

```yaml
# on a rule with no if, beside verdict
    findings:
      resolution:
        - { if: "finding/severity >= high", from: acme/leads }
        - { from: humans }
```

Because the only condition reads `finding/severity`, the first set with a true condition decides. A finding rated `high` or above goes to `acme/leads`. The list ends, as it should, with a set that has no `if`.

Now suppose `claude/code_review` fails. That failure is a single answer for the entire pull request, so every changed file under a rule that compares it, as in `claude/code_review = pass`, matters. If each such file's lists admit the person resolving, the answer can read `pass` once all Important findings are closed, without another review. If one file has `nobody`, no list, or a list that leaves the person out, their resolve leaves it at `fail` until a list for that file admits them.

Anyone listed can close findings with nothing fixed, and the `humans` fallback is broad, so the team should narrow it where possible.